**Stopping one customer from cancelling another's feed**

Fatima runs a multi-tenant Model Context Protocol (MCP) server. She worries that a customer who guesses another's callback address and filter values could cancel that feed or swap its signing secret. She considers treating the subscription ID as a password.

Webhook mode in the MCP Events Extension (SEP-3415, created 2026-10-05, status Final) prevents this cross-tenant tampering differently. It requires an authenticated principal, and subscription identity includes that principal:

```
(principal, delivery.url, name, arguments)
```

Guessing the URL, event name and arguments is therefore not enough to unsubscribe another tenant or rotate its secret. The `id` that the server derives is a routing handle and not a capability, so Fatima should not grant any access based on knowing it. Unauthenticated servers may offer poll and push, but not webhook.